**Any workaround for calling the Compliance API chat and file endpoints from a Claude Console org that has no parent?**

There's no key that gets you there. An organization like yours is called standalone: a Claude Console organization with no parent organization. The content endpoints need scopes such as `read:compliance_user_data`, and only a Compliance Access Key created in claude.ai can carry those. A standalone organization cannot create a Compliance Access Key, which leaves the content endpoints unavailable to it.

Swapping in a Console Admin API key doesn't help, since content calls made with it return a 403. That key is the one for the Activity Feed: if your organization is eligible and an organization admin creates the key while the Compliance API is enabled, it carries `read:compliance_activities`.